# Design note: MCP servers for unattended Claude Code work

**Goal.** Our team wants Claude Code to do useful work when nobody is at the keyboard. External systems reach Claude Code through MCP (Model Context Protocol) servers, so this note records three decisions about them.

## Decision 1: external events arrive through a channel

An MCP server is able to act as a channel, pushing messages into a Claude Code session. Claude can therefore react to webhook events, Discord chats, or Telegram messages while the user is away. We will use a channel for the webhook events that Claude should respond to.

## Decision 2: copied JSON keeps its transport name

Server documentation may give the transport as `streamable-http`, which is the MCP specification's name for it. Claude Code's `type` field accepts that value as an alias for `http` in `.mcp.json`, in `~/.claude.json`, and through `claude mcp add-json`. These two entries are therefore equivalent, and we will not rewrite pasted configurations:

```json
{ "type": "streamable-http", "url": "https://api.example.com/mcp" }
```

```json
{ "type": "http", "url": "https://api.example.com/mcp" }
```

## Decision 3: scripts check that servers loaded

Claude Code skips a misconfigured entry, such as one that has a `url` and no `type`. In a scripted run nobody is watching for the report. Our scripts will run with `--output-format stream-json`, because in that mode a skipped `--mcp-config` entry also shows up in the `mcp_server_errors` field of the `system/init` event. Each script reads that field and treats a reported entry as a failed run, since that server never loaded.